Tom is a conveyancer, someone who handles the legal transfer of property, and he works in Claude for much of the day. He asks whether registry data he could rely on can come into that work directly, and what kinds of jobs it is meant to support.

InfoTrack's listing in the Claude marketplace speaks to both points. It says InfoTrack delivers "authoritative, source-of-truth data" that powers due diligence, conveyancing and compliance workflows directly within Claude. That description is the listing's claim about InfoTrack, and the listing pairs it with real-time searches of official government and regulated registries in Australia. Conveyancing, Tom's field, is one of the three workflows named, alongside due diligence and compliance. He can add the plugin from claude.com/marketplace/plugins/infotrack with "Add to Claude."